After setting up a new iPhone, a home baker asks the Claude app, "Add milk and eggs to my grocery list." She expects to be asked for access to her lists, yet nothing pops up.

Claude for iOS normally prompts for permission when it needs to access reminder lists, a feature supported on all Claude plans. When permission prompts don't appear, three checks apply. First, confirm that the app for which Claude needs permissions, here Reminders, is installed and set up on the phone. Second, verify iOS system permissions by navigating to Settings > Privacy & Security. Third, ensure Claude for iOS has the necessary permissions enabled, which she can review in Settings > Claude.

Her grocery list also has to exist already, because Claude works only with items in existing lists and cannot create or edit the lists themselves.